An auction house assembles its Claude Enterprise plugin collection from three places: the main repository, a private GitHub repository owned by a contractor, and a GitLab project. A dry run calls the contractor's plugin missing and attaches only a warning to the GitLab one.

Both outcomes follow from how the Plugins API validates marketplaces. GitHub is read anonymously: `validate_repository` reads the repository itself that way, and both `validate_repository` and `validate_archive` do so for plugin sources on GitHub outside the repository. A private repository or private plugin source is therefore reported as not found, and the code `marketplace_repo_sign_in_required` can appear too. Uploading a `.zip` gets around a private main repository, but not a private external source.

Sources on other hosts are not fetched during validation. Such a plugin normally receives the warning `marketplace_validate_source_not_checked` and is checked when the marketplace actually synchronizes.